**Quoting users and bots in Claude Approvals conditions**

*My Claude Approvals policy file was refused with "a login goes in single quotes inside a condition". Fine, so I should quote every account name, Dependabot included?*

Not every one. In a policy condition for Claude Approvals, the GitHub pull request check that reports who still has to approve, logins and bots are written differently. If the word is a login, wrap it in single quotes:

```
"pr/opened_by = 'ana-acme'"
```

A bot takes the prefix `bot:` followed by its name, with no quotes around it:

```
"pr/opened_by = bot:dependabot"
```

So Dependabot is written as `bot:dependabot`, unquoted. Correct the condition in whichever form applies, because the refusal makes the whole policy file unusable until it's fixed.